**Some of our users will have long histories with big transcripts. Won't `list_sessions()` crawl if it has to parse every one just to draw a sidebar?**

It doesn't parse whole transcripts. The Claude Agent SDK's `list_sessions()` (Python, v0.1.51 or later) reads file stats plus slices from the head and tail of each transcript, which is why it scales. The result still has everything a session sidebar needs, with fields such as `session_id`, `summary`, `custom_title`, `last_modified`, `git_branch` and `tag`.

For long histories you can also page through results with `limit` and `offset`, loading more as the user scrolls:

```python
page_2 = list_sessions(directory=DEMO_DIR, limit=20, offset=20)
```

`DEMO_DIR` is the project directory whose sessions you are listing.